**Which tunnels does srt decrypt?**

The first bytes that a client sends decide how the proxy of Anthropic Sandbox Runtime (srt) treats a CONNECT tunnel. Bytes that are not TLS pass through opaquely, unless `refuseOpaqueTunnels` is set, in which case the tunnel is refused. A TLS ClientHello leads to termination within the SRT process itself, using the socket that the tunnel already has. This inspection follows a `200` answer to the CONNECT and applies to allowed hosts that are absent from `excludeDomains`. The setting that turns it on is `network.tlsTerminate`.